Checking that a Claude Tag gateway refuses bad tokens can be done offline, without depending on Anthropic, by minting tokens with throwaway keys generated locally. The refusals to confirm are wrong audience, bad signature, expiry, wrong issuer, `alg=none`, unknown key id and missing claims, alongside acceptance of a valid token against a local JWKS (JSON Web Key Set). Issuer cases, such as a token signed with another issuer's key, sit in `tests/test_issuers.py`. All of this is the `pytest` suite under `tests/` in `anthropics/claude-tag-wif-gateway-sample`.